# Worked Example: A Stock Lookup Tool for Claude in Go

A bicycle shop wants Claude to check inventory. The program uses the Anthropic Go SDK, which needs Go 1.25+, is installed with `go get github.com/anthropics/anthropic-sdk-go/v2`, and appears in code as `anthropic`. It also imports `github.com/invopop/jsonschema`.

The tool's input starts as a struct. Text in the `jsonschema_description` tag becomes the field's description in the schema.

```go
type StockInput struct {
	SKU string `json:"sku" jsonschema_description:"The product code to look up."`
}

func GenerateSchema[T any]() anthropic.ToolInputSchemaParam {
	reflector := jsonschema.Reflector{
		AllowAdditionalProperties: false,
		DoNotReference:            true,
	}
	var v T
	schema := reflector.Reflect(v)
	return anthropic.ToolInputSchemaParam{
		Properties: schema.Properties,
		Required:   schema.Required,
	}
}
```

Next comes the definition: a name, a description built with `anthropic.String`, and the generated schema. The result is wrapped in `anthropic.ToolUnionParam`, and the slice is assigned to `Tools` in `anthropic.MessageNewParams`.

```go
toolParam := anthropic.ToolParam{
	Name:        "check_stock",
	Description: anthropic.String("Returns the number of units in stock for a product code."),
	InputSchema: GenerateSchema[StockInput](),
}
tools := []anthropic.ToolUnionParam{{OfTool: &toolParam}}
```

When a response contains a tool use block, meaning a request to run the tool, the same struct receives the arguments. `CheckStock` is the shop's own function, and `toolResults` is a `[]anthropic.ContentBlockParamUnion`.

```go
for _, block := range message.Content {
	switch variant := block.AsAny().(type) {
	case anthropic.ToolUseBlock:
		var input StockInput
		if err := json.Unmarshal([]byte(variant.JSON.Input.Raw()), &input); err != nil {
			panic(err)
		}
		b, err := json.Marshal(CheckStock(input.SKU))
		if err != nil {
			panic(err)
		}
		toolResults = append(toolResults, anthropic.NewToolResultBlock(block.ID, string(b), false))
	}
}
```

The first argument, `block.ID`, is the ID of the tool use block that this output answers.